# How to add `x-mcp-header` support to an MCP SDK

These steps follow SEP-2243, the Model Context Protocol (MCP) proposal for HTTP headers on the Streamable HTTP transport (created 2026-02-04, now Final). A tool parameter marked with `x-mcp-header` has its value mirrored into an `Mcp-Param-` header, so that load balancers and proxies can read it without parsing the body. Check each step against the current MCP specification, which is authoritative where it differs from the SEP.

**1. In the server SDK, give tool authors a way to mark parameters.** SEP-2243 requires a mechanism, such as an attribute or a decorator, for marking a parameter with `x-mcp-header`. A marked property in the tool's schema looks like this:

```json
"region": { "type": "string", "x-mcp-header": "Region" }
```

**2. In the client SDK, extract and encode the values.** This job belongs to client SDKs. For the property above, the argument `"us-west1"` becomes `Mcp-Param-Region: us-west1`, while `" us-west1"`, with its leading space, becomes `Mcp-Param-Region: =?base64?IHVzLXdlc3Qx?=`.

**3. Decide per call whether the header is sent.** The client applies three rules:

- If the argument is null, as in `"region": null`, the client MUST omit the header.
- If the parameter is not in the arguments at all, the client MUST omit the header.
- If an optional parameter is provided, the client MUST include the header. Being optional in the schema does not make the header optional once a value is supplied.

**4. Validate on both ends.** The implementation requirements say that both sides must validate consistency between headers and body, so the check is needed in the client SDK as well as the server SDK.